Nonprofit staff use a grant-finding assistant, and some type a follow-up while Claude's turn has stopped with `stop_reason: "pause_turn"`. The API rejects those messages.

On a message thread (Claude API beta), a paused turn accepts no new `user` message. The app holds the follow-up and first continues from the paused response's `id` with an empty list. In Python, where `paused` is that response from a thread created on `claude-opus-5-6`:

```python
resumed = client.beta.messages.create(
    model="claude-opus-5-6",
    max_tokens=1024,
    messages=[],
    thread={"type": "continue", "previous_message_id": paused.id},
    betas=["message-threads-2026-08-12"],
)
```

Any other fixed fields from the create request are repeated too. If a 404 comes back, the app replays the full conversation, paused response included, in a new create request.

With the SDK thread helper, `send()` with no messages does this and replays on a 404 (`Send()` in Go and C#, `send_message()` in Ruby). Requests that enable Resumable Messages (beta) follow other steps.